A slug is the short name of a matter in the `matter-workspace` skill of the regulatory-legal plugin, part of Anthropic's claude-for-legal repository. Slugs are lowercase with hyphens, as in `acme-msa-2026`, `zenith-renewal` and `vendor-xyz-nda`. When a user runs `new <slug>`, the skill tells Claude to confirm that the slug is not already present at `matters/<slug>/` or `matters/_archived/<slug>/`. If the slug is being reused, Claude is to ask the user to pick a different one.